A complaint about a warehouse supervisor reaches the legal department. The attorney assigned to it expects weeks of interview notes and documents, a memo that keeps changing, and a shorter account for leadership at the end.

In the employment-legal plugin of Anthropic's Claude for Legal, a single skill named internal-investigation backs five commands for this work:

```
/employment-legal:investigation-open
/employment-legal:investigation-add
/employment-legal:investigation-memo
/employment-legal:investigation-query
/employment-legal:investigation-summary
```

He opens the new matter with `investigation-open` and adds documents and notes with `investigation-add`. `investigation-memo` drafts or updates the privileged investigation memo. When a question comes up, `investigation-query` lets him ask it against the open investigation log. For leadership, `investigation-summary` drafts an audience-specific summary from the memo. Both the memo and the summary are drafts for attorney review.